A credential shipped inside a webpage is available to every visitor of that page, along with everything it is permitted to do. That holds for an internal dashboard as much as for a public site, so Claude API requests should come from a back end that you operate. The Anthropic TypeScript SDK (`@anthropic-ai/sdk`) keeps browsers disabled until you opt in, as when debugging on your own computer, through a client option named `dangerouslyAllowBrowser`:

```typescript
const browserClient = new Anthropic({ dangerouslyAllowBrowser: true });
```